# Questions and answers: Claude Tag blocked by restricted compliance settings

**Why does Claude in Slack refuse to work for our organization?**
Claude Tag keeps channel memory and session transcripts, so organizations under a restricted compliance configuration can't use it. Zero Data Retention (ZDR) is one such configuration.

**Can an admin change a setting to get past it?**
No setting lifts the restriction. If the organization named by the block is the one you meant to use, take questions about its compliance configuration to your account team.

**The message appeared in a channel. What should we check?**
A channel message is about the Claude organization that the Slack workspace is paired to. Companies with more than one organization, such as a trial alongside the main one, may have paired the wrong one. An Owner in that organization can revoke the pairing, after which the workspace can be paired to the right organization.

**Is revoking safe to try as an experiment?**
No. It erases the workspace's Claude data, and the deletion can't be reversed. The loss includes memory, channel configurations, sessions, and the routines set up in the workspace's channels.

**I see the message in my DM with Claude and on Claude's Home tab. Is the pairing at fault?**
In those two places, the message is about the organization your own Claude account is connected to. If you are also a member of a Claude organization without a restricted compliance configuration, click **Disconnect** on Claude's Home tab and reconnect while that other organization is active.